Mei's dashboard job asks for Claude usage up to 17:45 UTC, yet the row it gets back says the period ended at 17:00. She suspects a clock bug in her code.

Nothing is broken. On the Claude API's beta endpoint `GET /v1/organizations/analytics/usage` (Get Token Usage By Dimension, for `read:analytics` or Admin API keys), each row's `ending_at` is the exclusive end of the period it covers, given as an RFC 3339 UTC timestamp. Without `time_bucket_width`, the report covers whole hours, so the requested `ending_at` is rounded down to the hour: `2026-03-02T17:45:00Z` becomes `2026-03-02T17:00:00Z`. Had she omitted `ending_at`, the row would use the earlier of now and `starting_at` plus 31 days, likewise rounded down.

When `time_bucket_width` is set to `1d`, `1h` or `1m`, the row's `ending_at` is instead the end of that row's bucket, and the request itself must include `ending_at`.